What counts as "the latest Claude models" when Anthropic describes migrating away from previous Claude versions? On Claude Platform the phrase refers to five documented destinations. Two of them carry version 5.6, two carry version 5.2, and one carries version 5.5. By name, they are Claude Opus 5.6 and Claude Sonnet 5.6, Claude Fable 5.2 and Claude Mythos 5.2, and Claude Haiku 5.5.